"Features of Claude" is the sixth module of the Claude Academy course "Claude with Google Cloud's Vertex AI". It has lessons on extended thinking, image support and citations. Prompt caching takes up three lessons: Prompt caching, Rules of prompt caching, and Prompt caching in action. A quiz on features of Claude comes at the end of the module.